**The `x-amz-security-token` header**

`x-amz-security-token` is the header that carries the AWS session token in the example curl request for List Workspace Rate Limits on Claude Platform on AWS. That beta Claude API endpoint lists a workspace's rate limits. The header is sent alongside the access key and secret key used for SigV4 signing, so the request presents three AWS credential values:

```bash
--aws-sigv4 "aws:amz:$AWS_REGION:aws-external-anthropic" \
--user "$AWS_ACCESS_KEY_ID:$AWS_SECRET_ACCESS_KEY" \
-H "x-amz-security-token: $AWS_SESSION_TOKEN"
```